**Q: First time using the Anthropic Python SDK. In the Claude Cookbook's Programmatic Tool Calling tutorial I don't see the API key pasted into the code anywhere. Where does it go?**

It goes in a `.env` file. The Claude Cookbook tutorial on Programmatic Tool Calling (November 24, 2025) has you put this line in that file, with your own key as the value:

```
ANTHROPIC_API_KEY=your_key_here
```

The Python code then calls `load_dotenv()` from `dotenv` to load your environment variables, and creates the client with no arguments:

```python
from dotenv import load_dotenv
import anthropic

load_dotenv()
client = anthropic.Anthropic()
```

The tutorial runs `load_dotenv()` in its setup step, before the client is created. It requires Anthropic Python SDK 0.72 or later.